The thinking system prompt is a system prompt that the Claude API adds by itself. It is added while thinking is active, meaning while the feature that has Claude reason through a problem before answering is in use. Its purpose is to support thinking, and it comes from the API, so the developer does not write it.